The `(1.0×)` in a cell such as `492 (1.0×)` is a ratio: 492 output tokens compared with 480. In the sample status table for an eval hill-climb on a Claude app, tool calls are likewise compared with 3.1 and cost per run with $2.60. Those reference values come from the starting row, which also lists a test score of 0.62, a train score of 0.60 and 19.8 s/turn. `/claude-api hillclimb` labels that row round 0, the baseline.